# Code review: a Python status check for an EFS bucket on Amazon S3

This script watches an Amazon S3 bucket used as customer-owned storage for Enterprise Frontier Safeguards (EFS, in beta). It calls the Admin API through the Python SDK.

```python
import anthropic

client = anthropic.Anthropic()

storage = client.beta.organization.external_storage.retrieve(
    "estrg_01SDCCSbTxrXDpWc1phhtcfK"
)

if storage.status.type == "active":
    print("bucket OK")
```

**Comment 1: the printed message claims too much.** A `status.type` of `active` says that at least one workspace is set to use the bucket. The status alone shouldn't be trusted to reveal a failure, and neither should the absence of an email. Add a check that new objects appear under `slab/` or `safeguards-data/slab/` while requests are being sent. Allow for the case where the destination was selected within the last few hours, since the change might not have taken effect.

**Comment 2: an alert needs repair steps.** This team created its IAM roles with its own tooling, so the alert should cover these causes:

- **Roles removed:** create them again with the same names, applying the trust policies and permissions from the file supplied by the **Connect storage** dialog. If nobody kept the file, contact the Anthropic account team.
- **KMS key disabled:** enable it.
- **KMS key scheduled for deletion:** cancel within the chosen waiting period of 7 to 30 days, and then enable the key, which AWS leaves disabled. Past that period AWS KMS deletes it, and what it encrypted becomes unreadable to everyone.
- **AWS organization policy blocking Anthropic:** put Anthropic's AWS account into the policy.